**Miro connector: research on the canvas**

The Miro connector for Claude includes a use case titled "Bring research onto the canvas". Claude researches a topic and then lays out what it found on a fresh Miro board. Example topics are competitors, user feedback, market trends and prior art. The findings take the form of diagrams, sticky notes, tables, docs and images, and the board is ready to share with the user's team.